**What does a Slack channel need before Claude Tag can answer CRM questions?**

A Go-to-market connection. Salesforce, HubSpot and Gong are examples of this type. It is required for pulling deal and account state with Claude Tag, because it is the connection that pulls the account and deal records. Check for it in the channel where the team plans to ask about renewals, stalled deals, pre-call briefs or a weekly pipeline digest. To see what the channel has, post this message there:

```text
@Claude what can you access from this channel?
```

If the Go-to-market connection is missing, an admin can add it.